**Choosing a credential for a pipeline that provisions agents**

A CI job that applies agents, environments and vaults for Claude Managed Agents on the Claude API has to hand the Anthropic Terraform provider a suitable credential. With federation, the rule behind the profile must carry `workspace:developer`, and every other scope fails. A workspace-scoped Developer API key is an alternative, but an Admin API key is not. For a person running Terraform, a login works when it keeps its default scopes, which `--scope org:admin` would replace.